A pet-care app asks the owner "OK to continue?" once per reply from `claude-sonnet-5-6`. Then a single reply ticks the terms box, starts a kibble subscription, and messages the shop, all under one approval.

With the browser use tool (`browser_toolset_20260801`), one turn can carry several calls, so the confirmation has to run in your executor ahead of each call. It should cover consequential actions and anything requiring affirmative consent: purchasing, modifying accounts, messaging, and accepting terms. In this Python sketch, the helper functions are your own:

```python
for call in calls:
    if is_consequential(call) and not owner_confirms(call):
        return_error(call)
        break
    run(call)
```

After a failure, stop, and answer every later call in the turn with `is_error: true` and the exact text `Not executed: an earlier action in this turn failed.`